A graduate student in marine biology keeps lab meeting notes and draft documents in Tana. She is curious whether connecting it to Claude only lets Claude look things up, or whether the connection also has tools for creating, moving and arranging material.

Tana's listing in the Claude marketplace shows tools of both kinds. For retrieving context and working with items and documents, it names ten:

```
contextRetrieval
getItemInfo
createItems
deleteItems
pinItem
moveDocuments
listEdges
manipulateTable
createArtifact
generateImageDocuments
```

Some names point toward reading, such as contextRetrieval, getItemInfo and listEdges. Others point toward changing or adding content, including createItems, deleteItems, pinItem, moveDocuments, manipulateTable, createArtifact and generateImageDocuments. This matches the listing's description of Tana as supplying context to Claude conversations and letting users write new items back to their team's knowledge graph.